**Why are my unpushed commits missing from a new Claude Code worktree?**

I thought a worktree always started from whatever I have checked out. I made three local commits, ran `claude --worktree`, and none of them are there.

That's the default behavior. The `worktree.baseRef` setting decides where new Claude Code worktrees branch from, and it takes one of two values:

- `"fresh"` is the default. The worktree branches from the default branch on the remote, usually `main`, giving you a clean tree that matches the remote.
- `"head"` branches from your current local `HEAD`, which brings your unpushed commits along.

You want `"head"`. Note that when you're already inside a worktree, `"head"` means that worktree's own `HEAD`.